By the tenth request, a film location scouting agent's payload is huge, because the client resends the full conversation each time. The developer's tally says the 100,000-token allowance is long gone, yet `claude-opus-5-6` keeps comparing sites.

The tally and the model's countdown measure different things. For task budgets on the Claude API (beta, header `task-budgets-2026-03-13`), the countdown reflects tokens the model has processed in the current agentic loop. Tokens resent between requests are not what it measures, so a client-side count might differ from the budget the model is tracking.

Mirroring the countdown in client code is the wrong repair. Decrementing the optional `remaining` field while resending full history under-reports the budget and causes an early finish. The better setup is a generous `total` in `output_config`, such as `"task_budget": {"type": "tokens", "total": 100000}`, which the model self-regulates against.